`mcpClient.readResource({ uri })` reads a resource from a connected Model Context Protocol (MCP) server. Two beta helpers in the Anthropic TypeScript SDK accept what it returns. `mcpResourceToContent` produces an item for a message's `content` array, which can sit next to a text block. `mcpResourceToFile` produces the `file` value for `anthropic.files.upload()`. The variable `anthropic` is the SDK client.

```typescript
import { mcpResourceToContent, mcpResourceToFile } from "@anthropic-ai/sdk/helpers/beta/mcp";

const resource = await mcpClient.readResource({ uri: "file:///path/to/doc.txt" });
await anthropic.beta.messages.create({
  model: "claude-opus-5-6",
  max_tokens: 1024,
  messages: [
    {
      role: "user",
      content: [
        mcpResourceToContent(resource),
        { type: "text", text: "Summarize this document" }
      ]
    }
  ]
});

const fileResource = await mcpClient.readResource({ uri: "file:///path/to/data.json" });
await anthropic.files.upload({ file: mcpResourceToFile(fileResource) });
```